"Where does this option even go?" asks a developer wiring Claude into a chess tutoring site. He wants Claude to spend more tokens when explaining a tricky endgame and is unsure whether that belongs in the message text or somewhere in the request.

It belongs in the request. The Claude Messages API has an effort setting, which governs how many tokens Claude spends on a response, and it is passed as the `effort` key inside the `output_config` parameter. In the Python SDK:

```python
import anthropic

client = anthropic.Anthropic()
prompt = "Explain how to win a king and pawn endgame using opposition."

response = client.messages.create(
    model="claude-opus-5-6",
    max_tokens=16000,
    output_config={"effort": "high"},
    messages=[{"role": "user", "content": prompt}],
)
```

Replacing `"high"` with another level is the only edit needed to try a different setting. Available levels differ by model, and each model is calibrated differently, so he should compare levels on real chess questions before settling on one.